Jonas is the technical co-founder of a five-person recipe app company. The company's Claude Team plan has three Standard seats and two Premium seats. He wants to know how much included spending he has each month for code that calls Claude, and what would change if he hired a sixth person.

Claude Team plans include monthly credits for the Claude API, pooled across all seats into one monthly balance. A team with three Standard seats and two Premium seats, like his, receives $260 a month. If Jonas adds another Premium seat for the new hire, the next cycle's credits rise to $360. The increase arrives with the next cycle because the pool is calculated from the seats on the plan each time credits are deposited. Both figures sit below the $500 cap that applies to the pooled monthly balance on Team plans.